**Many questions about one private contract**

Consider an app where lawyers ask Claude about contracts, each a private 80-page PDF on the app's server. One lawyer asks question after question about the same contract. Sending by URL is ruled out because the PDF has no public address, and base64 would place all 80 pages in each Claude API request. The better choice is a single upload to the Files API, after which each request carries the returned file ID in the document block's `source`.